**Everything but opening URLs for a robotics club's helper**

Students in a robotics club want an agent that edits motor-control code, runs builds and searches for part information. Their mentor prefers that it not pull in the contents of whatever links appear in code comments.

With Claude Managed Agents (beta), one Python SDK call covers this. It includes the built-in toolset, where all tools are on by default, and disables only `web_fetch`, the tool that fetches content from a URL:

```python
agent = client.beta.agents.create(
    name="Coding Assistant",
    model="claude-opus-5-6",
    tools=[
        {
            "type": "agent_toolset_20260401",
            "configs": [
                {"name": "web_fetch", "enabled": False},
            ],
        },
    ],
)
```

The `claude-opus-5-6` agent keeps `bash`, `read`, `write`, `edit`, `glob`, `grep` and `web_search`. On Amazon Bedrock, web search and web fetch are both unavailable regardless of this setting.